**Q: Quick check before I sign off on this: Claude Code and Cowork come as part of the Claude Enterprise plan, along with SSO?**

Yes, all three are included. Anthropic's description of the Claude Enterprise plan lists Enterprise security and compliance, chat, Claude Code, Cowork, connectors, SSO (single sign-on), directory sync (SCIM) and audit logs. The list ends with "and more," so it names the main features rather than all of them. It covers both what employees work in, meaning chat, Claude Code, Cowork and the connectors to company tools, and what administrators rely on, meaning SSO, directory sync and audit logs. Inclusion doesn't make usage free: under this plan, usage is charged at API rates on top of the per-seat price.